**Q: I have an identity provider registered for workload identity federation in my Anthropic organization and want to change a single setting on it. Do I have to resend the whole definition?**

No. The Claude API's beta Update Federation Issuer endpoint, `POST /v1/organizations/federation_issuers/{federation_issuer_id}`, is a partial update. Put the issuer's ID in the path and send only what you want changed. All six body parameters are optional: `check_jti`, `issuer_url`, `jwks`, `jwks_polling_disabled`, `max_jwt_lifetime_seconds` and `name`. One caveat is that `jwks`, when sent, replaces the full JWKS configuration. The call needs an OAuth access token with the `org:admin` scope, held below in `$ORG_ADMIN_TOKEN`, and archived issuers cannot be updated.

```bash
curl https://api.anthropic.com/v1/organizations/federation_issuers/$FEDERATION_ISSUER_ID \
    -H 'Content-Type: application/json' \
    -H 'anthropic-version: 2026-10-21' \
    -H "Authorization: Bearer $ORG_ADMIN_TOKEN" \
    -d '{"name": "github-actions"}'
```